**The List Agents endpoint has a `page` parameter, so I just send `page=1`, `page=2` and so on, right?**

Not on this endpoint. For `GET /v1/agents` in the Claude API's Managed Agents beta, `page` is a string that takes an opaque pagination cursor from a previous response, not a page number. Make the first request without `page`, then read `next_page` from the response and pass that value as `page` in the next request. Here `$NEXT_PAGE` holds the previous response's `next_page` value:

```bash
curl "https://api.anthropic.com/v1/agents?page=$NEXT_PAGE" \
    -H 'anthropic-version: 2026-10-21' \
    -H 'anthropic-beta: managed-agents-2026-04-01' \
    -H "Authorization: Bearer $ANTHROPIC_API_KEY"
```

Repeat until `next_page` comes back null, which signals that no more results remain.